**Q: Could you walk me through a sample `usage` object after `claude-fable-5` declines and server-side fallback kicks in on the Claude API?**

Here is one from the beta feature, with `FALLBACK_MODEL_ID` standing for the model that answered:

```json
{
  "usage": {
    "input_tokens": 412,
    "output_tokens": 264,
    "iterations": [
      {
        "type": "message",
        "model": "claude-fable-5",
        "input_tokens": 535,
        "output_tokens": 0,
        "cache_read_input_tokens": 0,
        "cache_creation_input_tokens": 0
      },
      {
        "type": "fallback_message",
        "model": "FALLBACK_MODEL_ID",
        "input_tokens": 412,
        "output_tokens": 264,
        "cache_read_input_tokens": 0,
        "cache_creation_input_tokens": 0
      }
    ]
  }
}
```

The first entry, of type `message`, is the declined `claude-fable-5` attempt: 535 input tokens and 0 output tokens. The second, of type `fallback_message`, is the attempt that answered, with 412 input and 264 output tokens. The top-level counts repeat 412 and 264 because they describe only the answering attempt. The 535 appears nowhere outside `iterations`.